`role: "system"` is a valid message role inside `messages` on select models in the Claude Messages API. Appending such an entry creates a mid-conversation system message, placed at the point where its instruction starts to apply:

```json
[
  {"role": "user", "content": "Draft a product blurb."},
  {"role": "assistant", "content": "Here is a first draft..."},
  {"role": "user", "content": "Now one for the travel mug."},
  {"role": "system", "content": "Use British spelling from here on."}
]
```

Claude applies the text as a system instruction, not as ordinary user text.